Per-thread caps do not exist in Claude Managed Agents. A multiagent session has a single session budget, a hard ceiling on spend at public list rates, and every thread draws on it. Pricing is done thread by thread, with each thread's consumption charged at the model that served it. Pausing is also individual: threads stop at the cap independently of one another.